An estimator who says "same as last time," or who has already approved the bid at Gate 2, has not yet authorized hours or a price. Those wait for a separate confirmation of the design, or a recorded estimator override, and Claude is told not to show the operation list and price it in one turn. Once given, the confirmation is logged with its lines and revision under `gates_passed` in the intake form, and a later drawing revision is not covered by it. This is the Gate 3 rule of the `rfq-to-quote` skill in Anthropic's Claude for Manufacturing plugin.